In "iOS Common Issues", the Zoom plugin's Meeting SDK troubleshooting guide in Anthropic's knowledge-work-plugins repository, upgrade regressions get two recommendations. After upgrading the Zoom Meeting SDK on iOS, compare protocol and category signatures against the prior version. Re-test custom UI extensions before anything else, since the guide says they are "usually most drift-prone."